# Decision guide: a message thread reached its compaction trigger without a summary

This guide applies to Claude Messages API threads that use threshold compaction (beta, the `compact_20260112` edit with `pause_after_compaction` set to `true`), available on the Claude API, Claude Platform on AWS, and Claude in Microsoft Foundry. Normally the API stops at the token trigger and returns a `compaction` block containing a summary, from which you start a new thread.

**Recognize the case.** The API also stops when no summary gets written. The block arrives with `content` set to `null`, and `stop_reason` is `"compaction"`, or `"refusal"` when safeguards blocked the summary. Look for the block, since `stop_reason` alone can miss it. Nothing from that request was stored.

**Rule out the empty block.** A new thread built on a `null` block contains none of the conversation, because the API ignores the block without an error. Under the `compact-2026-09-04` beta header, the same request fails with a 400 error.

**Choose among three recoveries.**

| Option | Notes |
|---|---|
| Send the same request again | Keep the same `previous_message_id` on a continue request. The new summary call might also fail, for example when the request has `tools`. |
| Write your own summary | Not suitable while an async tool call is running. |
| Send the full conversation without `thread` | This request accepts `instructions`. |

**Narrow the choice.**

* After `"refusal"`, an identical request might be refused again, so prefer the second or third option.
* With an async tool call still running, skip the second option. A thread started from your summary lacks the call, which leaves its later results with nothing to answer. The first and third options both keep the call.
* With a running call and `"refusal"` together, send the full conversation without `thread`.